Connecting to a Streamable HTTP server without opening the standalone `GET` notification stream is an option that the MCP Inspector offers for legacy-era connections only. It has no bearing on modern-era connections or on other transports. The option is off unless requested, and it is requested in the server's catalog entry by setting `suppressNotificationStream` to `true`.